An administrator at a retail chain tests Auto mode in Claude Desktop on 3P with Amazon Bedrock Mantle. For one model that the merchandising team depends on, the diagnostic report shows a `no_verdict` line, so the test of the provider's review doesn't pass for that model.

Claude Code's built-in safety check covers that gap only until February 16, 2027, at 10 AM Pacific Time (18:00 UTC). If the provider still doesn't review actions for a model that users need when the check ends, the administrator should turn off **Allow Auto mode**, the `autoModeEnabled` key.

Turning it off removes Auto mode from both the Claude tab and the Code tab. The change doesn't appear immediately: it takes effect for each user once that person quits and reopens Claude Desktop.